Rafael manages a warehouse and has Claude compile a stock report on a schedule and save it to Google Drive. In his ordinary conversations he always picks the setting that makes Claude ask first, and he assumes the recurring report follows the same rule.

He shouldn't count on that. Each scheduled task in Claude has its own approval mode, so a task that uses the Google Drive connector needs its own setting. To approve every change the report makes, such as creating a file or sharing one Claude created, Rafael selects **Manual** for that task. If he has other tasks that use Google Drive, he sets each of them to **Manual** too.

One choice can loosen this later. If Rafael selects **Allow for all scheduled runs** when Claude asks, later runs can use that tool without asking.